**I'm seeing "Auto mode needs a newer version of Claude Code", but I only use the desktop app through our company gateway. What exactly do I update?**

Update Claude Desktop itself, to version 19.9903.1 or later. In Claude Desktop on third-party (3P) with an LLM gateway, `Auto mode needs a newer version of Claude Code` appears when the built-in safety check has ended and an earlier Claude Desktop version is still trying to use it.

If the update has to wait, work in **Manual** mode in the meantime, and don't ask Claude to use a browser or the preview pane until the newer version is installed.